A tool function written with plain `def` under `@beta_tool` needs changing if the program talks to Claude through the Anthropic Python SDK's async client. Both the function keyword and the decorator are replaced before the tool goes to the beta tool runner, the helper that automates Claude's tool-use loop. The keyword becomes `async def`, and the decorator becomes `@beta_async_tool`.

```python
@beta_async_tool
async def get_weather(location: str, unit: str = "fahrenheit") -> str:
    """Get the current weather in a given location.

    Args:
        location: The city and state, e.g. San Francisco, CA
        unit: Temperature unit, either 'celsius' or 'fahrenheit'
    """
    return json.dumps({"temperature": "20°C", "condition": "Sunny"})
```